Hannah manages a small web agency's repository and wants every task that Claude adds during a Claude Code session to mention a ticket number. Her first script returned `"continue": false` for tasks without one, and the tasks were created anyway.

The script is a `TaskCreated` hook, a handler that Claude Code runs at that event, and this event ignores `continue: false`. To reject a task, the hook either exits with code 2 or prints a top-level block decision. Both cancel the task and send the message back to Claude:

```json
{
  "decision": "block",
  "reason": "This task has no ticket number"
}
```

If she chooses the JSON route, the hook should exit 0 and print only that object to stdout, using one signaling approach and not both.